**The two lists in a proposed rubric**

A proposed rubric, meaning the draft criteria for grading a Claude-powered app's outputs in an eval, should come with two lists. The first names the criteria being included. The second names the criteria that were considered and left out. Entries get a line explaining the reasoning. With both lists in view, the reviewer can see that an absent criterion was weighed, and can pull it back in after disagreeing with the stated reason.